**Q: I run Postgres on AlloyDB. Is there a Claude plugin for it, or would I only be able to query a database that already exists?**

There is one, and it covers more than an existing database. The Claude plugin marketplace lists a plugin named AlloyDB, and its listing describes what it does in one line: "Create, connect, and interact with an AlloyDB for PostgreSQL database and data." That gives users three things: creating an AlloyDB for PostgreSQL database, connecting to one, and working with the database and the data it holds. The AlloyDB plugin is marked "Anthropic verified" in the marketplace, and its listing page is at claude.com/marketplace/plugins/alloydb.